After deleting the stored record for a noisy incident-rehearsal thread in Slack, a site reliability lead named Tomoko found another record of Claude's work in the very same thread. Halfway through the rehearsal, a teammate had sent `@Claude !restart`.

In Claude Tag, Claude's work in Slack is stored as sessions, and one thread can have more than one session, for example after that restart command. Deleting a single ID can therefore leave part of the thread's record behind. Using the Compliance API, Tomoko goes through the list of remote sessions and collects the `id` of each session whose `slack` field has the thread's `channel_id` and `thread_id`, including archived sessions. She then sends a delete request for each `id`. This works on the Enterprise plan with the Compliance API enabled, and the delete endpoint is in beta.